**Both IDs in the Get Compliance Role URL are UUIDs, right? I wrote one UUID validator for both.**

Only one of them is. In the Claude API's Get Compliance Role endpoint, `GET /v1/compliance/organizations/{org_uuid}/roles/{role_id}`, the `org_uuid` parameter is the organization UUID, but `role_id` is a tagged ID. A tagged role ID looks like `rbac_role_abc123`, and a longer sample value is `rbac_role_01SGBg3kEnZrdsVR2QmyJbvD`. A UUID check applied to `role_id` would reject values in that form, so keep the UUID validator for `org_uuid` alone. The `id` field in the response uses the same tagged format as `role_id`. Both path parameters are typed as strings.